**Q: Isn't an "evaluation dataset" just a collection of different prompts that I compare against each other?**

No. In prompt evaluation for the Claude API, the evaluation dataset holds the inputs that you feed into a prompt. The prompt is the thing being tested, and the dataset is what you test it with. For each combination of prompt and input, you run the prompt and analyze the results.

Claude Academy's "Building with the Claude API" course shows the split clearly. Its prompt is a Python template that asks Claude for a solution to `{task}`, and its dataset is a list of tasks such as "Create a Python function to extract the AWS account ID from an ARN". With three tasks and one prompt, there are three combinations to run and analyze.